Amira is migrating her team's Claude Code rules from Linux files to Windows-side management in stages. Her first step is a Windows file containing a single switch and no rules. She worries that this nearly empty file will outrank the real rules in WSL and leave developers unrestricted.

The switch is `wslInheritsWindowsSettings`, the managed setting that makes Claude Code on WSL read the Windows policy chain. Her managed settings file under `C:\Program Files\ClaudeCode\` holds only this:

```json
{
  "wslInheritsWindowsSettings": true
}
```

A Windows source with nothing but this key doesn't count as a policy source, whether the value is `true` or `false`. A lower-priority source therefore still supplies the policy, which for Amira means her files in `/etc/claude-code`. The exemption is for those two values: on Claude Code v2.1.282 or later, an invalid value makes the source count as a present admin document.